When a Model Context Protocol (MCP) group is approved, it needs resources set up, and its repositories then need routine administration. Both jobs are planned for automation. Hosting, deployment, DNS and supporting resources are planned to get shared workflows as well. The body that lists these two items among its initial deliverables is the MCP Infrastructure Working Group, and each group still keeps responsibility for its own work and services.